**Q: Hi! My company runs Claude in Microsoft Foundry and I'd like to try it from the command line with `ant`. What do I configure, and what do I pass as the model?**

Name your Foundry resource and provide an API key from the Foundry portal. The `ant` CLI then sends requests to that resource:

```sh
export ANTHROPIC_FOUNDRY_RESOURCE=my-resource
export ANTHROPIC_FOUNDRY_API_KEY=...
ant messages create \
  --max-tokens 1024 \
  --message '{role: user, content: "Hello, Claude"}' \
  --model claude-opus-5-6
```

The `--foundry-resource` flag is another way to set the resource. On Foundry, `--model` takes the name of your deployment. That name defaults to the model ID, which is why `claude-opus-5-6` works above. If someone gave the deployment a different name, pass that name to `--model` instead of the model ID.